"Give the run a one-hour time limit." is a system prompt line for Claude Managed Agents (beta) agents that have dynamic workflows enabled. A workflow run, in which a workflow written by the agent runs many agents on the pieces of a task, has a default lifetime of 24 hours. The agent can set a shorter lifetime, and this line asks it to. The duration is chosen per job: a few times longer than the work should take, and under 24 hours.